# What Chat is in Claude Desktop on 3P

Claude Desktop on third-party (3P) includes a conversational surface called Chat, meant for quick questions and drafting. Its defining property is a narrow reach. Tasks and Code sessions work with folders that you grant and with a code-execution environment. A Chat conversation instead gives Claude a deliberately small set of tools, and Claude can touch nothing else on the machine.

## How a conversation starts

A message typed on the home screen does not always open a Chat conversation. Current versions of Claude Desktop have Unified Claude on by default, and tasks are on along with it, even where `coworkTabEnabled` is set to `false`. While Unified Claude is on, a home-screen message starts a task. The exception is some devices running an earlier version of Claude Desktop, where the same message starts a Chat conversation.

## Where the content goes

The inference provider that you configured runs every Chat conversation. Anything Claude reads during the conversation becomes part of it, so that material goes to the provider too. The history of conversations is kept on the user's device. Nothing is synced to a server, and no server-side index of past conversations exists.

## Where Claude creates files

Drafting often ends in a file, and Chat has a place for that. Each conversation has its own scratch directory, a working directory in which Claude can create and edit files such as documents, data files and HTML artifacts. Claude can then offer those files to the user for download or preview. The directory belongs to one conversation, so a second conversation has a scratch directory of its own.